The monthly spend cap on Claude Platform on AWS is a ceiling attached to each of the Start, Build, and Scale usage tiers. Once an organization's usage in a calendar month hits its tier's cap, API requests return HTTP 429. Retries keep failing until 00:00 UTC on the first day of the following month, unless the organization moves to a higher tier before then. Request a higher tier if you want a larger cap or earlier access.